**Decision guide: goal or loop in Claude Code**

Claude Code has two features for letting Claude run with less hands-on supervision. They answer different needs.

**Choose a goal when you can describe the finish line better than the route.** The `/goal` command takes a completion condition, a description of what "done" looks like. Claude then works across turns until a fast evaluator confirms that the condition holds. Claude's first impression that it has finished does not end the work. One constraint decides whether a goal is usable: the evaluator reads the transcript and nothing else. The condition therefore has to be checkable from output that Claude produces, such as the results of a test run.

**Choose a loop when you are waiting on something external.** Loop runs a prompt on an interval between turns. The interval is either fixed or self-paced. Typical uses are polling a CI run or a deploy and acting once its state changes.

| Situation | Feature |
|---|---|
| You know the end state, such as passing tests, but not the steps | Goal |
| A CI run or deploy has to be checked repeatedly | Loop |

**Know how the loop stops before starting it.** A self-paced loop stops when you press Escape while it is waiting for its next run. A fixed-interval loop behaves differently: it continues until you ask Claude to cancel it, or until seven days have passed.